**Workload Identity Federation for flagged message reads**

Workload Identity Federation is the way a workload on Claude Platform gets an access token to read the flagged messages in a Safety Case, using the Safety Cases API (beta, part of the Compliance API). In the Claude Console, create a federation rule with the `flagged_messages:read` scope and match it to one exact workload identity. The service account attached to the rule must have the admin role as well.